`anthropic.com/role` is the label on components of self-hosted Claude Managed Agents on Kubernetes, with values that include `server`, `dispatcher` and `sandbox`. A rollback uses the `server` value to look up the server Deployment's name:

```bash
server=$(kubectl -n cma-server get deployment -l anthropic.com/role=server -o jsonpath='{.items[*].metadata.name}')
echo "$server"
```

If nothing is printed, confirm that `kubectl` points to the right cluster.